Two tickets arrive for the same Claude API project. One reads "use sonnet for the summaries and opus for the reviews," and the other names "sonnet 5.6" and "opus 5.6." Both lead to identical configuration, because a family name with no version number resolves to the 5.6 release in these two families. The summaries run on `claude-sonnet-5-6` (Claude Sonnet 5.6) and the reviews on `claude-opus-5-6` (Claude Opus 5.6).